When a single reply's tool results exceeded the context window, Claude could drop the largest results while compacting and continue, or else the following message succeeded. Claude Desktop v6.28899.2 brought this to Chat, Code and Cowork in third-party (3P) deployments on 2026-11-19. It was not a complete fix, as some gateways, very large PDFs and scheduled tasks could still bring a session to an end. The error it addressed was "Prompt is too long".